Wei's agent host connects to three Model Context Protocol (MCP) servers. A set of loaded instructions says to read `references/checklist.md`, and his code searches the local disk for that path and finds nothing.

Those instructions are a skill delivered by the MCP Skills extension (`io.modelcontextprotocol/skills`): a directory with a `SKILL.md` file and optional supporting files. Clients resolve relative references against the skill's root directory. For the `code-review` skill at `skill://code-review/SKILL.md`, the path `references/checklist.md` becomes `skill://code-review/references/checklist.md`.

Wei then fetches that URI with `resources/read`, and he must send the request to the server that supplied the skill, because all skill reads use the originating server.

```json
{
  "jsonrpc": "2.0",
  "id": 3,
  "method": "resources/read",
  "params": {
    "uri": "skill://code-review/references/checklist.md"
  }
}
```

This request follows protocol revision `2026-07-28` or later, with the required `_meta` metadata omitted for brevity.